A governance lead at an insurance brokerage finds that a plain yes or no rarely captures how her team decides on AI proposals; the usual answer is "yes, if." The cold-start interview in Anthropic's ai-governance-legal plugin (claude-for-legal repository) records more than a verdict. For each AI use case it captures one of three statuses: approved, conditional or never.

For a conditional use case, Claude captures what it takes to proceed. The skill lists privacy review, impact assessment, legal sign-off, specific vendor only, a human-in-the-loop requirement, and disclosure to affected parties as possibilities. For a never, Claude captures why it is a hard no, probing for a specific regulation, company policy, or past incident. The resulting use case registry therefore holds each status together with its conditions or its reason.